An `@Claude` mention in Slack that draws silence or a notice can mean the channel hasn't left the earlier Claude in Slack app behind. Four outcomes are checked in order, and the first that fits applies. Slack Connect channels get no reply at all. Channels shared across workspaces in an Enterprise Grid get a notice that Claude can't respond there. Channels with a guest get the guest notice, except where the guest setting is **Full access**. All remaining channels get the retirement notice. This is how Claude Tag treats mentions wherever the Legacy version is still in effect.